A team running a cloud IDE for robotics students added a persistence prompt last week and needs realistic targets for judging it. They used Anthropic's "Finishing work" system prompt text, which tells Claude Fable 5.2 to avoid stopping while requested work is still owed.

Anthropic measured a version of it by replaying recorded sessions from an agentic coding product at `medium` effort. About half as many sessions ended with unfinished work that could have been continued, and output tokens increased by about 30 percent. Most endings that asked permission or offered to continue went away. Endings where the model lists what remains and then stops were not removed, so the team should expect those to persist.

Claude Fable 5.2 checks in less under this text. The IDE should therefore keep its own confirmation step before risky or irreversible actions, such as overwriting a student's branch.